**Q: I linked our production project for user profiles on Claude Models on Google Cloud (Google managed). That covers staging too, right? And am I finished?**

No on both counts. The link is per project, so every Google Cloud project that sends user profile IDs has to be linked to the organization that creates your user profiles. If staging sends IDs, link it as well. After linking, tell your Anthropic account team which projects you linked.

One check comes earlier if you offer zero data retention (ZDR) to end customers. Before you link a project for customers who aren't eligible for ZDR, review how to keep ZDR off a Google Cloud project. The order matters, since you can't unlink a project yourself, and moving a link means contacting your account team.